**How hard can our reporting job hit the Analytics API with a tenant usage key? We have three keys, so I assume we get three times the allowance.**

Extra keys don't add to the allowance. In Claude for Government, tenant usage keys (a beta feature that reads usage and estimated cost across a tenant's organizations through the Analytics API) share one limit. You can send at most six requests per minute across all of your tenant usage keys combined, and at most two requests at the same time. Three keys draw on the same six requests per minute as one key does. If several scripts or teams use these keys, coordinate their schedules so that their combined traffic stays within both limits.